**The `Authorization` header for Update Google-Managed Project Data Controls**

`Authorization: Bearer $ANTHROPIC_API_KEY` is how Anthropic's sample request authenticates to Update Google-Managed Project Data Controls, the beta Claude API endpoint for a Google Cloud project's key and bucket settings.

```bash
-H "Authorization: Bearer $ANTHROPIC_API_KEY"
```

The credential must identify a user or a service account. Two kinds qualify: an OAuth access token with the `org:admin` scope, or an organization-scoped API key belonging to a user or service account whose organization role can update these controls. The `admin`, `owner` and `primary_owner` roles can. An Admin API key receives a `403` error.